Error 4711 is Zoom's scope mismatch error: the token's scopes do not include the one the API endpoint requires. The partner-built Zoom plugin's OAuth skill gives this example:

```javascript
// Token has: meeting:read
// API requires: meeting:write
await axios.post('https://api.zoom.us/v2/users/me/meetings', {...}, {
  headers: { Authorization: `Bearer ${token}` }
});
// Error 4711: Insufficient scope
```

The fix is to add the required scope in Zoom Marketplace for S2S or Chatbot apps, or to request it in the authorization URL for User or Device flows, and then re-authorize the user so the new scopes are granted.